Any team at an animation studio can request a certificate from a shared internal signing service. A pipeline developer wants to use it for the proxy that connects Claude Enterprise to a render-queue MCP server, then forget about it.

Both ideas need changing under the MCP tunnel's "Your own server certificate" option on Docker Compose, the option in which you issue the proxy's `tls.crt` and `tls.key`.

First, dedicate the certificate authority (CA) to the tunnel. Anyone who holds a connect token, the credential that the tunnel client reads to connect, can impersonate your proxy if they can get a certificate for your tunnel domain from your CA. A shared signing service widens that opening.

Second, track the expiry date. This deployment runs no setup component and no renewal job, so the studio must renew the server certificate itself before it expires.